Having a chance to influence how Claude develops, by talking with Anthropic teams about features or product ideas, is one reason Anthropic gives for students to become ambassadors. It also points to AI workshops that its own team leads and to meeting fellow students from across the world. Anthropic presents these as the reasons to join a Claude campus program.